When a skill is copied by itself into another repository, its scripts travel without the rest of the project they came from. This is what happens to the Claude Code skill in anthropics/single-agent-loop-kit, which belongs in a person's own agent repository when the kit is used on their system. Since the skill is copied alone, the CLAUDE.md of Anthropic's single agent loop kit requires that the scripts in `skill/scripts/` remain free of dependencies.